`session.deleted` tells you that a Claude Managed Agents (beta) session was deleted. It ends any active event stream, and the session emits nothing afterward. `session.error` has a different job: it reports that an error occurred during processing. Its payload includes a typed `error` object, and that object has a `retry_status` field.